**Q: Where's the field for thinking tokens on a Managed Agents agent? Can't find it.**

There isn't one. Choosing a thinking budget with `budget_tokens`, the deprecated feature called extended thinking, is possible only on Claude's Messages API. In Managed Agents, the control you have is effort, which you set on the agent's model. Thinking still happens there without a budget from you. On Claude 4.5 models, Managed Agents switches on manual thinking by itself with a fixed budget that you can't change, and on newer models it uses adaptive thinking.